**Where templates live in an Agent Skill: `SKILL.md` or `assets/`**

`SKILL.md` is the file holding an Agent Skill's core instructions, and `assets/` is a directory in the skill where output templates can be stored. A short output-format template can sit inline in `SKILL.md`. A longer template belongs in `assets/`, and so does a template that only some cases call for. When a template is stored in `assets/`, `SKILL.md` should reference it, which lets the template load only when it is needed.